**Claude Tag writes the document you name**

Claude Tag isn't limited to meeting notes when it works from a call transcript's thread. It writes whichever document you name from that same thread. A decision doc is one option: when a call settled a single question, ask Claude for a decision doc instead of notes, and it draws on the thread where the transcript was posted.